A team lead reviewing a pull request for a fitness coaching app notices that a junior developer has placed both Zoom credentials in the iPhone app's configuration. She suspects one of them belongs elsewhere and wants something to cite in her comment.

The Zoom plugin, a partner-built plugin in Anthropic's knowledge-work-plugins repository, settles it in its Video SDK iOS reference. There `ZOOM_VIDEO_SDK_SECRET` is listed as required with the condition "Yes (server only)". Its purpose is JWT signing for the Video SDK token, the token that the app uses to join a session. The same reference says that `VIDEO_SDK_TOKEN` is generated backend-side and sent to the app, so the secret is needed where the signing happens.

Her review comment asks the developer to remove `ZOOM_VIDEO_SDK_SECRET` from the iOS configuration and set it on the server.